A new data team has joined Sofia's company, and she needs to see which workspaces are attached to an existing rule in the Anthropic organization, then attach one more. She scripts such chores in Go.

A federation rule's workspaces have their own beta service in the Anthropic Go SDK: `client.Beta.Organization.Federation.Rules.Workspaces`. `List` sends GET /v1/organizations/federation_rules/{federation_rule_id}/workspaces and returns `*pagination.PageCursor[anthropic.BetaFederationRuleWorkspace]`. `Add` sends POST to the same path and returns `*anthropic.BetaFederationRuleWorkspace`. In both methods the string argument is the federation rule's ID, followed by a params struct specific to the method. Sofia's script has an SDK client called `client` and a `context.Context` called `ctx`.

```go
var list anthropic.BetaOrganizationFederationRuleWorkspaceListParams
page, err := client.Beta.Organization.Federation.Rules.Workspaces.List(ctx, federationRuleID, list)

var add anthropic.BetaOrganizationFederationRuleWorkspaceAddParams // fill in first
added, err := client.Beta.Organization.Federation.Rules.Workspaces.Add(ctx, federationRuleID, add)
```